**In the Zoom plugin's Linux sample for the Meeting SDK, the "joined" callback fires when the status reaches `MEETING_STATUS_INMEETING`, doesn't it?**

It doesn't. In the Meeting SDK Linux reference of the partner-built Zoom plugin (anthropics/knowledge-work-plugins), the joined callback fires on `MEETING_STATUS_CONNECTING`. The class is `MeetingServiceEventListener`, which implements `IMeetingServiceEvent` from `meeting_service_interface.h` and takes three callbacks. Its method `onMeetingStatusChanged(MeetingStatus status, int iResult)` maps statuses to them: `MEETING_STATUS_CONNECTING` calls the joined callback (`onMeetingJoined`), `MEETING_STATUS_INMEETING` calls a separate in-meeting callback (`onInMeetingCallback`), and `MEETING_STATUS_ENDED` calls the ended callback (`onMeetingEnded`).

```cpp
void onMeetingStatusChanged(MeetingStatus status, int iResult) override {
    if (status == MEETING_STATUS_CONNECTING) {
        if (onMeetingJoined) onMeetingJoined();
    }
    else if (status == MEETING_STATUS_INMEETING) {
        if (onInMeetingCallback) onInMeetingCallback();
    }
    else if (status == MEETING_STATUS_ENDED) {
        if (onMeetingEnded) onMeetingEnded();
    }
}
```